Can one key read the Safety Cases of a second organization under the same parent organization? On Claude Platform, the key created for the beta Safety Cases API cannot, since its reach ends at the organization it belongs to. That boundary concerns organizations, not tasks: whoever holds the key can also manage workspaces and carry out its other usual admin operations. Both properties belong to the Console Admin API key, the credential that this API uses on Claude Platform.